A privacy program manager with no law degree is setting up drafting help for his team. The company's lawyer sits on another floor, and he wonders whether the tool can take account of that arrangement.

It can. In the privacy-legal plugin from Anthropic's claude-for-legal GitHub repository, the practice profile written by the cold-start-interview skill has a "Who's using this" section with three role options:

```markdown
**Role:** [Lawyer / legal professional | Non-lawyer with attorney access | Non-lawyer without attorney access]
**Attorney contact:** [Name / team / outside firm / N/A — fill in if non-lawyer]
```

He would be recorded as a non-lawyer with attorney access. Because he is a non-lawyer, the attorney contact is filled in, with a name, team or outside firm. The role has a practical effect: it determines which work-product header the plugin puts at the top of its reviews and analyses.